A platform engineer is writing a nightly script that pulls yesterday's Claude spending into the company's internal dashboard. Before writing any code, he needs to ask the organization's administrator for the right credential, and he isn't sure what to request.

The data comes from the Claude API's beta Get Cost By Dimension endpoint, `GET /v1/organizations/analytics/cost`, which reports cost in USD over a date range. Two kinds of credential work for it: an API key that has the `read:analytics` scope, or an Admin API key. One of the two is required, and either is enough.

His request to the administrator can therefore name exactly that: "an API key with the `read:analytics` scope, or an Admin API key." Neither credential helps an organization with HIPAA readiness enabled, whose requests to this endpoint return a 400 error.